An administrator at a research lab has Claude Desktop on Macs, on Linux workstations, and on a group of machines fed by a bootstrap server. She has begun retyping settings into the Enterprise Admin Console by hand.

The console can import an existing configuration file instead. It reads JSON, `.reg` files, `.mobileconfig` profiles, and XML `.plist` files. The file comes from wherever the configuration lives today:

* **macOS**: the `.mobileconfig` profile or XML `.plist` file that the MDM deploys. For a signed profile or a binary `.plist` file, the console shows the command that converts it.
* **Linux**: `/etc/claude-desktop/managed-settings.json`.
* **Bootstrap server**: the JSON that the server returns.

If she writes JSON herself, the keys go at the top level, named exactly as in the Claude Desktop configuration reference.